Diego uses Claude Code for quick, mechanical chores such as renaming variables, and he connects through the Claude API. His model thinks by default, reasoning before it answers, and he wants that step off for these small jobs.

Claude Code 2.1.166, released June 6, 2026, made three controls disable thinking on models that think by default via the Claude API: the environment variable `MAX_THINKING_TOKENS=0`, the flag `--thinking disabled`, and the per-model thinking toggle. Diego picks whichever suits the moment:

```
claude --thinking disabled
```

```
MAX_THINKING_TOKENS=0 claude
```

The change had a boundary. It applied to models reached through the Claude API, and behavior on third-party providers was unchanged. A coworker of Diego's who connects through such a provider got no new behavior from these controls in 2.1.166.